Writing a request-recording hook for a sailing weather-briefing bot, a developer reaches the headers and is about to copy all of them "just in case". The recordings are meant to explain lost reasoning on Claude Fable 5.1.

For diagnosing preserved thinking (the Claude API check that a replayed `thinking` block's system prompt, tools and earlier messages are unchanged), a capture needs the request body and one header, `anthropic-beta`. The `x-api-key` and `Authorization` headers must never be recorded.

Nothing is lost by leaving the rest out. `drop_block_probe.py`, the script that replays captures against `/v1/messages`, reads only the body and that header, and it warns when a capture carries a credential. It authenticates on its own with `ANTHROPIC_API_KEY` or `ANTHROPIC_AUTH_TOKEN`. The probe is first-party only and cannot replay captures taken on Amazon Bedrock or Google Cloud Vertex AI.